The head of a small research group has to explain to colleagues how an automated currency carry report is put together, step by step, and which data calls sit behind it.

In the LSEG Financial Analytics Plugin (GitHub repository anthropics/financial-services), `/analyze-fx-carry` follows a seven-step workflow:

1. Gather input.
2. Get the spot rate with `fx_spot_price`.
3. Price the forward at the target tenor with `fx_forward_price`.
4. Map the full carry curve with `fx_forward_curve`.
5. Assess volatility risk with `fx_vol_surface`.
6. Get historical spot context with `tscc_historical_pricing_summaries`.
7. Synthesize the report.

The first step asks the user for a currency pair and, optionally, a tenor and valuation date. The last step writes up the results. The five steps between them each name one LSEG tool, called in the order shown.